A user with the allow rule `Bash(git *)` may still see a prompt in Claude Code's Manual permission mode. When Claude Code can't fully analyze a Bash command, it asks first, even if a rule covers part of that command; sandboxed commands in auto-allow mode can run without this question. Manual mode also requires approval by default for unmatched commands, a behavior named fail-closed matching.